Showing that a product deserves to exist and showing that a business deserves to grow are two separate tests, and Anthropic assigns each one to its own startup stage. The first belongs to the MVP stage, named for the minimum viable product. The second belongs to the Launch stage. Anthropic draws this contrast in its guide for founders, "The Founder's Playbook: Building an AI-Native Startup."